Newer does not guarantee cheaper or better. Claude Fable 5.2 posted a lower score on one research benchmark in Anthropic's tests, and two version moves raised cost in some tests. The broader picture was positive: no quality loss on SWE-bench Pro or Terminal-Bench 3, a gain on most moves, neutral latency, savings reaching 40% on typical workloads and 87% per solved task on a coding benchmark. These figures describe the Claude Platform lever called upgrading the model, which is worth testing on your own tasks before switching.